After absorbing several specialists one after another, the main assistant at Siobhan's insurance software firm now lists dozens of actions it can take, many of them rarely used. She asks at what point the list is long enough to act on, and what to do about it.

Anthropic's single-agent-loop-kit sets a rough threshold in its fold step, where each folded subagent's API calls become tools the main agent calls directly. If the main agent now carries more than about 30 to 50 tool definitions, the kit advises deferring the less common ones behind tool search so that they are loaded on demand.

Siobhan counts her definitions while wiring the latest fold into the main agent. Finding the total above that range, she keeps the frequently used tools in place and moves the uncommon ones behind tool search.